Twice in one week, a car-repair shop's diagnostic assistant failed with an identical 400 `invalid_request_error` from the Claude Messages API, though the code paths differed. The message included `` `tool_use` ids were found without `tool_result` blocks immediately after ``. Each time, Claude had returned a mixed `tool_use` response: calls to the shop's own functions plus a web search, a server tool that waits until those functions are answered.

Two mistakes in the follow-up produce this one message. On Monday, the parts-lookup function crashed and the app sent no `tool_result` block for it. On Thursday, every result was present, but a line reading "Scanner output:" preceded them. To diagnose the error, confirm that each client `tool_use` block has its `tool_result`, and that no text or other content comes before those blocks.